**Q: My MCP server sent `list_changed`, then errored when Claude Code asked for the new list. Do all its tools vanish from the session now?**

No. A `list_changed` notification is how a Model Context Protocol (MCP) server tells Claude Code that the tools, prompts, or resources it offers have changed, and Claude Code responds by sending a refresh request. When that request fails, Claude Code holds on to what it discovered earlier: the server's previous tools, prompts, and resources stay in place. They remain until a later refresh succeeds. Until then, the session reflects the older list, so a tool your server just added won't be there yet.